**Stored builds never change; the pointers do**

Nothing in Claude Enterprise edits an existing plugin version. A Plugins API upload, an upload in claude.ai and a Git synchronization each add a fresh, immutable version. What moves is a pair of pointers on the plugin: one to the newest version and one to the version members are given. Normally the second keeps up with the first, as long as the plugin's pin flag stays at its default. The pointers are `latest_version_id` and `served_version_id`, and the flag is `served_version_pinned`, whose default is `false`.